Which of five workspace actions runs in the litigation-legal plugin depends on the first word typed after the command. The skill's instructions direct Claude to look at the first token of `$ARGUMENTS` and branch on it: `new`, `list`, `switch`, `close` or `none`. A matter's slug may follow, as in this call:

```
/litigation-legal:matter-workspace switch zenith-renewal
```

The full argument pattern, `<new | list | switch | close | none> [slug]`, belongs to the `matter-workspace` skill in Anthropic's claude-for-legal repository.